**How do I add the genomics platform server to the bio-research plugin?**

Download `txg-node.mcpb` from https://github.com/10XGenomics/txg-mcp/releases. That file installs the genomics platform MCP server, an integration that gives access to cloud analysis data and workflows. The `start` skill of Anthropic's bio-research plugin refers to this server by the placeholder `~~genomics platform` and has Claude mention it during orientation. It is a separate installation that requires downloading a binary file, and it is optional. It is one of two such extras, the other being a tool database from Harvard MIMS that installs from its own file.